Telling Claude where you are in your thought process, disclosing your experience with the problem and the codebase, and letting it act like a thought partner all give it context about your starting point. One author ranks this as the most important part of finding unknowns, meaning whatever the prompt fails to capture about the real work. The same author credits Claude with very fast codebase and internet search, more knowledge of the average topic than the user has, and quicker iteration after failure. The advice appears in "A field guide to Claude Fable 5," dated July 6, 2026.